**Is an Anthropic SDK "upgrade guide" about switching to a newer Claude model?**

*New here. I saw a major-version upgrade guide mentioned and assumed it covered changing the model my app calls.*

No, it covers the library. An Anthropic SDK major-version upgrade guide deals with upgrading the SDK package itself from one major version to the next, such as taking the Python SDK from 0.x to 1.x. For those package changes, the guide kept in the SDK's GitHub repository is the authoritative list. The Python one is at `https://github.com/anthropics/anthropic-sdk-python/blob/main/MIGRATION.md`. Changing Claude models is a separate job, handled by the per-model migration guides on platform.claude.com.